**Comparison: three Kowalah skills that deal with customers**

Kowalah, a Claude marketplace plugin for marketing team leaders, includes three skills centred on customers. Each can help run a process, improve it or set it up, but they look at different customers for different ends.

| Skill | Opening of its description | Customers in view | What the process covers |
|---|---|---|---|
| churn-reduction | "Which customers are at risk, and what do we do?" | Customers to keep and grow, including those at risk of leaving | Spotting the risk and acting in time |
| customer-advocacy | "We need case studies, references and reviews. Who's asking customers?" | Happy customers | Finding them, asking at the right moment, getting approval, producing the story |
| customer-interviews | "When did we last talk to customers about why they bought?" | Customers grouped by persona | A standing programme on why people buy, expand, renew and leave |

Churn means customers leaving, and churn-reduction approaches it as shared work: the marketing team keeps and grows customers alongside customer success.

The customer-advocacy skill starts from the satisfied end of the customer base. It is meant for teams short of case studies, references and reviews, and the customer's approval is one of its named steps.

With customer-interviews, the subject is customers' reasons. A persona is a type of customer, and the interviews are organised by persona as a standing programme.

These three processes belong to a team, and Kowalah's listing makes a claim about teams as well. It says that a Kowalah account puts the team's context, processes and goals in one place, so everyone works from the same playbook.